**If I started Claude Code with `--allow-dangerously-skip-permissions` and then background the session, does it gain a way around permissions that I never agreed to?**

No. The `--allow-dangerously-skip-permissions` flag is one of the launch flags that carries through when a Claude Code session moves to the background, for example with `/background`. Its effect there is limited to keeping the `bypassPermissions` permission mode reachable in the backgrounded session. Carrying it grants nothing new.

The `bypassPermissions` mode still requires that your acceptance of the bypass disclaimer be on record, and backgrounding doesn't remove that requirement. Background sessions are the ones listed in agent view, the research-preview screen that `claude agents` opens.